**Q: I don't want a specific MCP extension, I want the proposals about extensions as a concept. Those would be filed under Extensions Track, right?**

No, and filtering by that type would miss them. Two Specification Enhancement Proposals (SEPs) for the Model Context Protocol (MCP) deal with the extension mechanism itself, and neither is an Extensions Track proposal:

- SEP-2133, "Extensions", is Standards Track and was created on 2025-01-21.
- SEP-3392, "Extension Lifecycle", is a Process proposal created on 2026-09-25.

Both have status Final, the status for a SEP finalized with its reference implementation complete. The Extensions Track type is carried by proposals such as SEP-2640 "Skills Extension". On the MCP docs site, the two you want are at `/seps/2133` and `/seps/3392`.